**One tool per response, max. How, in Python on the Claude Messages API?**

Parallel tool use is on by default, so you have to turn it off. Set `disable_parallel_tool_use` to true inside the `tool_choice` object, because it is not a top-level request parameter:

```python
response = client.messages.create(
    model="claude-opus-5-6",
    max_tokens=1024,
    tools=tools,  # your tool definitions
    tool_choice={"type": "auto", "disable_parallel_tool_use": True},
    messages=[
        {"role": "user", "content": "What is the weather in Boston and Denver?"}
    ],
)
```

With type `auto`, Claude calls at most one tool per response and may still answer in plain text. With `any` or `tool`, it calls exactly one, but models without forced tool use return a 400 error for those types. On such models, stay with `auto`.